**Can a revocation be followed by a user message?**

No. When an application revokes a tool partway through a Claude API conversation, whatever follows the revoking system message must be an assistant message, or nothing at all. A user turn right after it breaks the placement rule. The rule applies to the `tool_removal` block of mid-conversation tool changes (beta, enabled by `inline-tools-2026-09-15` or `mid-conversation-tool-changes-2026-07-01`, unsupported on Claude Sonnet 5). The Python list below satisfies it by putting the removal last:

```python
messages = [
    {"role": "user", "content": "Summarize the trip plan."},
    {"role": "system", "content": [
        {"type": "tool_removal", "tool": {"type": "tool_reference", "name": "get_weather"}},
    ]},
]
```